The author of a pub-quiz writing tool has enabled self-delegation so that a themed round, say five inventors, can be researched in parallel. What stumps him is the wording of the instructions.

Claude Managed Agents (beta) gives a coordinator its delegation tools automatically, and the coordinator decides when to use them, so the `system` prompt is where to describe the split. An example for a research assistant on `claude-opus-5-6` whose roster is `{"type": "self"}`, as Python SDK arguments to `client.beta.agents.create`:

```python
model="claude-opus-5-6",
system="You are a research assistant. When a request splits into independent sub-questions, delegate each to a copy of yourself, one self-contained task per copy, then verify and combine their reports. When a request needs dozens of sources read, start a workflow run that reads them in parallel and combines the findings.",
```

The second sentence covers copies: one self-contained task each, with verification left to the coordinator. The third says when to start a workflow run, which is needed because dynamic workflows stay on.